**Q: I remember the MCP lock in Claude Code only counting when it's in the top managed source. Still true? And whose server list gets used?**

On Claude Code v2.1.273 or later, the lock isn't limited to the top source. `allowManagedMcpServersOnly` takes effect even when it is set in an admin source that ranks below the winning managed source. While the lock is on, Claude Code takes the managed `allowedMcpServers` list from the highest-priority admin source that sets one. For example, if the winning source has no list and a lower admin source does, the lower source's list is the managed one. Check that your fleet runs v2.1.273 or later before relying on this.